`INVALID_PURPOSE` in a Claude Code SSL certificate error calls for reissued certificates. Ask your IT team to reissue every root or intermediate certificate that has either of two defects: it isn't marked as a certificate authority (CA), or it doesn't allow server authentication. Once you have the new certificates, replace the old copies in your CA bundle with them.